`tool_choice={"type": "auto", "disable_parallel_tool_use": True}` is the Claude Python SDK argument that restricts `claude-opus-5-6` to at most one tool call per response. A plain text answer with no tool call is still possible. Every other argument matches a standard tool use request:

```python
client = Anthropic()

response = client.messages.create(
    model="claude-opus-5-6",
    max_tokens=1024,
    tools=[
        {
            "name": "get_time",
            "description": "Get the current time in a given timezone",
            "input_schema": {
                "type": "object",
                "properties": {
                    "timezone": {
                        "type": "string",
                        "description": "The timezone, e.g. America/New_York",
                    }
                },
                "required": ["timezone"],
            },
        }
    ],
    tool_choice={"type": "auto", "disable_parallel_tool_use": True},
    messages=[
        {
            "role": "user",
            "content": "What time is it in New York and Los Angeles?",
        }
    ],
)
print(response.content)
```